Clicking through from a picture in Claude shares something beyond the search itself. On Team and Enterprise plans with image search results active, following a URL associated with an image causes information about that click to be sent in anonymized form. Microsoft's privacy policy governs it, because the click data goes to Bing, whose Bing Image Search supplies the images.